**Q: My HTTP MCP server connects fine in the MCP Inspector with default settings, so I've covered the 2026-07-28 behavior, right?**

No. The MCP Inspector's default protocol era is `legacy`, so a default connection does not exercise the 2026-07-28 behavior. The protocol era is the setting that picks which behavior the Inspector uses, and edge-case testing of an HTTP server should run under both eras, `legacy` and `modern`.

To exercise the 2026-07-28 behavior, set `modern` or `auto` in Server Settings, or set `protocolEra` in the catalog file, the Inspector's writable server list. For an ad-hoc target, pass `--protocol-era legacy|auto|modern` at launch:

```bash
mcp-inspector --server-url https://api.example.com/mcp --transport http \
  --protocol-era modern
```

Repeat your invalid-input, missing-argument and concurrent-call tests in each era.